Request a 24-hour key for Claude Platform on AWS from a credential that has 20 hours left, and the key lasts 12 hours. Make the same request from a credential with 5 hours left, and the key lasts 5. The outcome is always the lesser of the requested duration, the underlying credential's expiry and 12 hours. These credentials are short-term API keys, used when SigV4 signing isn't practical, and you mint them with the token-generator package for your language.